**Changing how the Chat SDK quickstart's research analyst behaves**

To give the research analyst a different model or a different system prompt, a developer working in `managed-agents/chat-sdk` of anthropics/claude-quickstarts edits a single file. The app pairs Vercel's Chat SDK, which owns the browser chat window, with Claude Managed Agents, which are agents that Anthropic runs server-side. Everything that determines the analyst's behavior comes down to a model plus a system prompt, and both are kept in `setup/agent-config.ts`.